**`classifier_verdict: "block"`**

`"block"` is a `classifier_verdict` value on Claude Code's OpenTelemetry event `claude_code.tool_decision`, in v2.1.301 or later. It normally means that the auto mode classifier blocked the tool call. A classifier check that fails partway through can also end with this value. As a result, a partial classifier outage can appear as more blocks rather than as `"unavailable"`, the value for a failed request to the classifier.